Creating and canceling a Mollie subscription each have a tool named for them: `CreateSubscription` and `CancelSubscription`. Mandates are covered by `CreateMandate` and `GetMandate`, and customer creation by `CreateCustomer`. An AI agent reaches these through the Mollie MCP server, the toolkit built on the Mollie API and listed as the Mollie plugin in the Claude marketplace.